**Q: I've got a large migration with many separate pieces. Which multiagent option in Claude Managed Agents should I reach for? I assumed subagents were the standard answer.**

Use dynamic workflows. In multiagent orchestration (beta), they are the fit for most work that needs more than one agent. The agent writes a program that runs many agents in phases and combines their results, and the server runs it in the background.

Workflows suit work with many pieces, parallel work, and long tasks that should complete sooner. Migrations are a typical example, along with audits, deep research, and cross-checking.

Subagents, which the agent delegates to directly, are the choice when it should follow up after a report or needs specialists that you list.